# Case study: a C# service that kept sending its long-term token

An order-tracking service written in C# calls Claude in Amazon Bedrock on the `bedrock-mantle` endpoint. It uses the package from `dotnet add package Anthropic.Bedrock` and passes only a region to the client:

```csharp
var client = new AnthropicBedrockMantleClient(new() { AwsRegion = "us-east-1" });

var message = await client.Messages.Create(new()
{
    Model = "anthropic.claude-opus-5-5",
    MaxTokens = 1024,
    Messages = [new UserMessageParam { Content = "Hello, Claude" }],
});
```

The service then takes its text from the first item of `message.Content` whose `Value` is a `TextBlock`.

**What changed.** An administrator blocked long-term bearer tokens (Amazon Bedrock API keys used in place of request signing). The statement for `bedrock-mantle` denies `bedrock-mantle:CallWithBearerToken` on `Resource` `*` when `StringEquals` finds `bedrock-mantle:bearerTokenType` equal to `LONG_TERM`. A second statement covers `bedrock-runtime`. The policy was attached as a service control policy (SCP) to the member account in AWS Organizations, which reaches every IAM user there, new ones included. Attaching it to one user would have missed tokens generated later in the console, since each gets a fresh IAM user.

**What the team tried.** They exported `AWS_ACCESS_KEY_ID`, `AWS_SECRET_ACCESS_KEY` and `AWS_SESSION_TOKEN` on the host, and the calls were still denied.

**Cause.** The old long-term token remained in `AWS_BEARER_TOKEN_BEDROCK`. The client first uses credentials given at creation, then that variable, and only then its AWS credential chain, which holds the three key variables. With nothing passed at creation, the blocked token took priority.

**Fix.** Removing `AWS_BEARER_TOKEN_BEDROCK` from the environment lets the client fall through to the AWS credential chain.